Vercel AI Gateway is a Vercel primitive that, according to Vercel's Claude Marketplace listing, gives a user one API key for access to hundreds of models. Fable, Opus, and Sonnet are named among those models. The listing also states that the gateway comes with automatic failover and charges no extra fees.